Kenji, a solutions consultant, sees the same bank three times this week: a technical session on Monday, a pricing talk with procurement on Wednesday, and a wrap-up with the project lead on Friday. He doesn't want three copies of the same company background, yet each meeting needs its own angle.

The briefing guide of the weekly-prep-brief skill, which belongs to the partner-built Common Room plugin in Anthropic's knowledge-work-plugins repository, has an edge case for multiple meetings with the same company. It tells Claude to research the account once, share that research across the meetings, and differentiate the meetings by attendees and objectives. For Kenji, the bank is researched a single time and that work serves all three entries, while each entry differs in who is attending and what the meeting is meant to achieve.